When a member shares a Claude artifact by inviting an outside email address, whether for the first time or as a re-invitation, the event lands in the Compliance API activity feed (`GET /v1/compliance/activities`) under the artifact owner's organization. The inviting member appears as the actor. The record names the artifact in `claude_artifact_id`, the invitation in `claude_artifact_invite_id` and the recipient's address in `invitee_email`, and it also carries a `role` field. Its `type` value is `claude_artifact_invite_created`.